**Q: I'm new to the claude-for-manufacturing plugin. Once `root-cause-capa` has raised a supplier-caused flag, that means someone decided the vendor is at fault and `supplier-quote-request` can start sourcing, right?**

No. A supplier-caused flag is the handoff saying that a vendor caused a defect, but its existence is not approval. The `approval_state` field gates the whole payload. A flag in the `draft` state is only a finding to review, and only a flag whose state is `approved` starts a sourcing action. The contract states that the consuming skill, `supplier-quote-request`, "must never infer approval from the flag's existence." It has to read the field and find this value before acting:

```yaml
approval_state: approved
```